# Lab exercise: three terminals and one sandbox pod

**Goal:** confirm that a new Kubernetes install of self-hosted Claude Managed Agents runs an agent's command inside a sandbox pod. The object names below are those of a new install. A server values file with `earlierNames: true` uses different names.

**Terminal 1 holds the tunnel.**

```bash
kubectl -n cma-server port-forward --address 127.0.0.1 svc/cma-server 8400:8400
```

Because of `--address 127.0.0.1`, the command fails when another program already holds port 8400. Do not go on after such a failure, since that program could read the keys that you send to the port. Free the port and run the command again.

**Terminal 2 runs the `ant` CLI.**

```bash
export ANTHROPIC_BASE_URL=http://127.0.0.1:8400
export ANTHROPIC_API_KEY=$(kubectl -n cma-server get secret cma-server-keys -o jsonpath='{.data.CMA_SERVER__API_KEY}' | base64 -d)
```

The base URL uses `127.0.0.1` and not `localhost`. The key is the server API key, stored in the `cma-server-keys` Secret. Create an agent, start a session, and ask the agent to run `hostname`. Name the environment `default`, which the Helm charts create, where the quickstart uses `compose-sandbox`.

**Terminal 3 watches the pods.**

```bash
kubectl -n cma get pods
```

The hostname in the agent's reply should match a pod listed beside the dispatcher's.

**Check your understanding**

1. You return 20 minutes after the agent's turn ended and see only the dispatcher's pod. Why? *By default, a sandbox pod goes away about 5 minutes after the turn ends. Ask the agent to run `hostname` again.*
2. Which namespace holds the key, and which holds the sandbox? *The Secret is in `cma-server`, and the sandbox pod is in `cma`.*

Press Ctrl+C to leave the chat.